**Q: Porting our Claude bot from Python to Ruby and Java. In Python I stream message thread turns with `thread.stream(...)` and `stream.get_final_message()`. What are the equivalents?**

Both names vary by SDK. The message thread helper (beta, header `message-threads-2026-08-12`) keeps the conversation on the server and sends only new messages. These calls stream a turn and return the completed reply:

| SDK | Stream | Finished response |
| --- | --- | --- |
| Python | `thread.stream(...)` | `stream.get_final_message()` |
| TypeScript | `thread.stream(...)` | `stream.finalMessage()` |
| Ruby | `thread.stream(...)` | `stream.accumulated_message` |
| Java | `thread.sendStreaming(...)` | `thread.lastMessage()` |
| C# | `thread.SendStreaming(...)` | `thread.LastMessage` |
| Go | `thread.SendStreaming(ctx, params)` | `thread.LastMessage()` |
| PHP | `$thread->sendStream(...)` | `$thread->lastMessage()` |

Watch the Java port: in Java, C#, Go, and PHP, the last-message accessor doesn't return a refused turn, so read refusals from the stream's events.